Idiolect is a plugin listed in the Claude marketplace. Its stated purpose is to make Claude write in the user's real writing voice rather than in a generic AI voice. The listing's one-line summary reads: "Make Claude write in your real writing voice." To do this, Idiolect builds a profile from writing the user has actually produced.